# Worked example: two requests through Claude's Text Editor Tool

This example uses a Claude 4 or later model with Text Editor Tool version `text_editor_20250728`. The tool allows Claude to request file operations, and the developer's server executes them.

## A single-step request

The user writes: "Write a one sentence description of the code in the ./main.py file."

1. Claude sends a tool use request with this input:

```json
{"command": "view", "path": "./main.py"}
```

2. The server reads the file and returns its contents as a tool result, the message part that carries a tool's output back to Claude. In this case the file holds a `hello` function that prints "hi there".
3. Claude replies in text, based on the code it read, that the function prints a greeting.

The `view` command's input carries a `path`, which can point to a file or a directory.

## A multi-step request

The user then writes: "Write a function to calculate pi to the 5th digit in main.py, then create a test.py file to test it."

Claude works through this task automatically with text editor commands. It reads the existing `main.py`, adds the new function, creates `test.py`, and writes the tests. The server executes each request as it arrives.

The tool offers more than one way to change an existing file. Claude can insert text at a specific line number, or it can replace text. A replacement uses the `str_replace` command, whose input has three fields: `path` names the file, `old_str` holds the text to replace, and `new_str` holds the text that takes its place. Claude can also view a specific range of lines instead of an entire file, and it can create new files such as `test.py`.